Tool definitions can shift during a Claude Opus 5.6 conversation even when the application's own code edits nothing. It happens when tools come from an MCP server through the MCP connector and the server's tools change between requests. Such a change can fail the thinking block prefix check, which by default answers with a "bound to a different conversation" 400 error. Teams migrating to Claude Opus 5.6 should guard against this with a pinned list of MCP tools, currently in beta.